**Got my `BetaMonetaryAmount` built. Is there another step before it goes into `.budget(...)` on a Managed Agents session? Rust.**

One more: wrap it. `BetaMonetaryAmount` only describes a sum of money, as a string of cents plus a currency such as `BetaCurrency::Usd`. In the Anthropic Rust SDK, `BetaManagedAgentsBudget::limit(cap)` turns that sum into the value that the `.budget(...)` method of `SessionCreateParams` accepts.

```rust
// "4000" cents = $40.00
let cap = BetaMonetaryAmount::builder().amount("4000").currency(BetaCurrency::Usd).build();
let params = SessionCreateParams::builder()
    .agent(&agent_id)
    .environment_id(&environment_id)
    .build()
    .budget(BetaManagedAgentsBudget::limit(cap));
```

Import `BetaManagedAgentsBudget` from `anthropic::types::beta::sessions`. Then pass `params` to the beta method `client.beta().sessions().create(...)`. Creation is the only moment to supply the budget, since Claude Managed Agents doesn't let you add one to a session afterwards.